**Q: We run with fast mode. When a request gets refused and another model picks it up, do I need to think about speed at all?**

Yes. On Claude Platform, fallback (another model taking over a refused request) has documented rules for how it combines with fast mode. The "Fallback with fast mode" reference page covers which speed a fallback attempt runs at, so confirm it there instead of guessing from the original request.

The page also says what to set for each way of falling back. Work out which way your application uses, for example server-side fallback through the `fallbacks` request field or client-side fallback through SDK middleware, and apply the settings given for that one.